**The creator is gone, so why does this key still authenticate?**

An admin removes a contractor from a Claude Console organization and later notices that a deployment pipeline the contractor set up still calls the Claude API successfully. The pipeline's key acts as a non-human identity with an ID like `svac_...`, so the contractor's removal did not affect it. Archiving that identity would make the key stop working. This is how a service account key behaves: it outlives its creator's membership but not an archived service account.